After a disk wipe, a developer of a birdsong field-notes app restored his shell config but none of his saved Claude logins. `ANTHROPIC_PROFILE=fieldnotes` is set again, and his Python app now stops with an error where he expected it to try another credential.

That is how current Anthropic SDKs behave: when `ANTHROPIC_PROFILE` names a profile that doesn't exist, the result is an error, with no fall-through. The TypeScript SDK before 1.0 and the PHP SDK before 1.0 skip the missing profile instead. The `ant` CLI treats it as an error from version 2.17.0, unless `ANTHROPIC_API_KEY` or `ANTHROPIC_AUTH_TOKEN` is set.

He checks which profiles exist and recreates the missing one, since logging in creates it:

```sh
ant profile list
ant auth login --profile fieldnotes
```